`videosdk-windows-dotnet-desktop-framework-quickstart` is the WinForms sample named in the UI Integration Guide for Zoom Video SDK Windows, part of the Zoom plugin in Anthropic's knowledge-work-plugins GitHub repository. For WinForms it is split into two projects. `ZoomVideoSDK.Wrapper` is the C++/CLI bridge, with `ZoomSDKManager.h` holding the managed class definition and `ZoomSDKManager.cpp` holding the bridge between native and managed code. `ZoomVideoSDK.WinForms` is the C# application, in which `ZoomSDKInterop.cs` is the high-level C# wrapper, `MainForm.cs` contains the UI and event handlers, and `Program.cs` is the entry point.